**Q: My teammate says you get a badge for "Introduction to Evals" just by watching all the videos. True?**

That isn't how the badge is earned. In the Claude Academy course "Introduction to Evals", you earn the completion badge by passing the graded quiz. The short videos are one part of the teaching: each of the four main lessons opens with one, then shows how Meridian, a fictional engineering consultancy, built and ran an eval for one prompt. An eval here is a test on your own cases that gives you a number to decide from. Work through those lessons, then pass the graded quiz to get the completion badge.